An agent that should act and then stop until a person approves has an official Claude Managed Agents cookbook to follow, as does an on-call agent. Its flow has five steps: pager alert, investigation, an opened pull request, a pause for a human to approve, and the merge. Working through it shows how a webhook event triggers a session and how custom tools, Skills and human-in-the-loop gating are used. Anthropic's name for this cookbook is sre_incident_responder.